A travel-booking startup runs two Claude Managed Agents: one on `claude-haiku-5-5` that sorts customer emails and one on `claude-opus-5-5` that plans itineraries. Its backend polls both agents' sessions every few seconds to see whether they are waiting for input. The developer wants to be told instead, and wonders whether the choice of model limits that.

Managed Agents webhooks fit, and they are in beta on every model. Availability does not depend on which supported model an agent uses, so neither agent has to switch. The developer registers an endpoint (an HTTPS URL on port 443 with a publicly resolvable hostname) on the Webhooks page of the Claude Console and subscribes it to `session.status_idled`, which fires when an agent awaits input. Each event carries a `type` and an `id`, and the backend fetches the session with a `GET` call.